**Reading the reason in `Couldn't reach the background service (...)`**

When a Claude Code session fails with `Couldn't reach the background service (...)`, the text between the parentheses states why the service that hosts background sessions couldn't be started or reached. One possible reason is a launcher problem. If the parenthesized text describes a launcher, the setting to examine is the environment variable `CLAUDE_CODE_PROCESS_WRAPPER`, which should hold the absolute path of an executable that ends by calling `exec "$@"`.